**Q:** How does the acknowledgment letter in the privacy-legal dsar-response skill deal with delays and fees?

**A:** The acknowledgment template in the dsar-response skill, from Anthropic's claude-for-legal repository, covers both when confirming a Data Subject Access Request (DSAR). On delays, it tells the requester that if more time is needed because the request is complex, or because other requests from them arrive at the same time, they will be told before the initial deadline and given the reason. If the regime allows an extension, the letter cites the controlling provision. On fees, the default line is "No fee applies to this request." The alternative wording says a fee applies only if the regime permits it and the request is manifestly unfounded or excessive, and the provision must be cited.